A high school biology teacher wants help with her own workload, and her students keep asking how to take better notes and prepare for tests. She looks for tools from companies that use Claude.

The Education category of Anthropic's "Powered by Claude" directory, a curated list of such businesses, includes three. MagicSchool serves the teacher: it is an AI platform built for K–12, and its listing says over 6 million educators use it. It offers curriculum-aligned tools, district-level safety and AI literacy for students. Notability provides a note-taking toolkit with study features meant to help users learn their content more quickly. StudyFetch helps students create interactive study materials, flashcards and quizzes from their course content, so it fits test preparation based on what the class has actually covered.